The security initial-response template belongs to the ticket-triage skill in Anthropic's customer-support plugin. It thanks the customer for flagging the concern, says the matter is under immediate review and has been escalated to the security team, and promises findings within a stated timeframe. Its last line, which recommends an interim protective action, appears only if action is needed.

```
Thank you for flagging this — we take security concerns
seriously and are reviewing this immediately.

I've escalated this to our security team for investigation.
We'll follow up with you within [timeframe] with our findings.

[If action is needed: "In the meantime, we recommend
[protective action]."]
```